**Q: We build on Claude Platform and have an organization in the Claude Console. Can we manage Plugins with the Plugins API from there?**

No. The Plugins API, including endpoints such as Update Plugin (`POST /v1/organizations/plugins/{plugin_id}`), is available only to Claude Enterprise organizations. A Claude Platform organization, the kind managed in the Claude Console, does not have access to it. Being on Claude Enterprise is necessary but has one exclusion: an organization with HIPAA readiness enabled can't use the Plugins API either. Access therefore means a Claude Enterprise organization where HIPAA readiness is off.